In beta as part of the Compliance API, the Safety Cases API puts the handling of Safety Cases within reach of an organization's own software over HTTP. A Safety Case comes from Anthropic, and the organization that receives it has 7 calendar days to notice it, investigate, and respond. The API supports three actions toward that deadline: discovering each new Safety Case, reading the messages flagged in it, and submitting the response that the team has decided on.